A process running inside an organization's network can get through to MCP servers exposed over a Claude Enterprise MCP tunnel if it has a path to one particular component. That component decrypts incoming requests and passes them along routes to the servers, and it performs no authentication of whoever calls it. It is the tunnel's proxy. Callers in the network therefore remain a threat despite the TLS session between Anthropic and the proxy.